What happens when a genealogy assistant on Claude Mythos 5.2 shortens a long census excerpt from turn three before sending turn twelve? Its developer added the shortening to save tokens and assumed that the worst case was a little lost detail.

The cost is larger, because Claude Mythos 5.2 has preserved thinking. The Claude API checks every replayed `thinking` block against the system prompt, tools and earlier messages that its `signature` recorded, and a rewritten earlier turn no longer matches. There are two possible outcomes. With `drop_block`, the reasoning after the edit point is lost, so everything Claude worked out about the family tree since turn three is gone. With `error`, the request fails. Neither outcome keeps the reasoning in play. To avoid both, the assistant should leave the excerpt as it was sent and only append to the conversation.